# Decision Guide: Filling `decision`, `awarded` and `triggered_by`

In Anthropic's claude-for-manufacturing plugin, the `supplier-quote-request` skill records a buyer's sourcing choice in a selection record, defined by the supplier-bid contract. Three questions settle several of its fields.

**What did the buyer decide?** The required `decision` enum accepts four values, and the value determines whether an `awarded` list is needed.

| `decision` | Is `awarded` required? |
|---|---|
| `award` | Yes |
| `split_award` | Yes |
| `no_award` | No |
| `rebid` | No |

Each entry in `awarded` carries `bid_ref`, `supplier_id`, `supplier_name`, `breaks`, `tooling_price`, `lead_time_production`, `validity_until` and `approval_status`. The `breaks` are the quantity breaks, each with quantity, uom, unit_price and currency, copied as they appear on the bid.

**Did the buyer follow the skill's advice?** Two fields are required whatever the outcome. `recommended_bid_refs` lists the bids that the skill recommended, and it is left empty when the skill made no recommendation. `follows_recommendation` is a boolean. The pair exists so that a buyer who overrides the recommendation leaves a visible trace of having done so.

**What started the sourcing event?** The required `triggered_by` object answers this in one of three shapes:

- `{kind: quote, inquiry_ref, line_no, operation}` when a quote started it.
- `{kind: supplier_caused_flag, ncr_ref}` when a supplier-caused flag started it, with a reference to the NCR.
- `{kind: direct}`, which carries no further fields.

As an illustration, a buyer who chooses a single supplier for an operation on a customer quote produces `decision: award`, an `awarded` list with that supplier's entry, and a `triggered_by` of kind `quote`. Had the same buyer chosen `rebid`, `awarded` would not be required, while `recommended_bid_refs`, `follows_recommendation` and `triggered_by` still would be.